Priya, a business analyst, has started drafting a lookup table for her tool adoption report. She expects one team's integration to be labelled "Atlassian MCP server" and another's "mcp-atlassian", and she plans to merge the spellings by hand.

For names like these, the Claude API's beta Get Connector Usage endpoint (`GET /v1/organizations/analytics/connectors`) does the merging itself. It normalizes connector names from their various sources, so "Atlassian MCP server" and "mcp-atlassian" both appear as "atlassian". Her report should look for the normalized form in the `connector_name` field. One exception deserves handling in her code: some rows carry an opaque connector id in `connector_name`, with the readable name in `connector_display_name` when it can be resolved. The endpoint needs a Claude Enterprise plan and an API key with the `read:analytics` scope.